Browsing diagnosis codes can start from a whole chapter or from a narrower category. The letter "E" identifies the Endocrine diseases chapter, while the three characters "E11" identify the Type 2 Diabetes category. Claude's ICD-10 connector accepts either form, a single-letter chapter or a 3-character category, in its `get_by_category` tool.